Frustrated by how long a contested design question is taking, a tools vendor building on the Model Context Protocol (MCP) drafts a post suggesting that the project double the number of people who make final technical calls.

Those people are Core Maintainers. Under SEP-2148, the MCP Contributor Ladder (a Final process proposal created 2026-01-15), they hold final decision-making authority for MCP's technical direction, which is the highest level of trust in the community. The role is intentionally limited so that the technical vision stays coherent while the project scales.

Her suggestion therefore runs against the design. When Core Maintainer bandwidth is short, the ladder's remedy is clearer delegation to Maintainers (the stewards of specific areas), Working Group Leads and Interest Group Facilitators, and not a larger number of Core Maintainers. A post about what could be delegated to those roles would fit the project's approach better.